Four tools are allowed for the slash command in Anthropic's anthropics/financial-services repository that converts a PowerPoint template into a reusable skill: Read, Write, Bash and Glob. They appear in the command file as `allowed-tools: ["Read", "Write", "Bash", "Glob"]`. Two file extensions are named for its input, .pptx and .potx, and the user supplies the file as a path, following the hint `argument-hint: "[path to .pptx or .potx file]"`. The command configured with these settings is `ppt-template`, part of the financial-analysis plugin.